A script that installs Claude Code plugins can get a structured result instead of a sentence meant for people. The result arrives as a single JSON object on the final line of stdout, in place of the usual human-readable message, and earlier lines may hold a command the marketplace declares. To get this output, add `--json` to `claude plugin install`.

```bash
claude plugin install formatter@my-marketplace --scope project --json
```